Anthropic's pair of system prompt additions for Claude Fable 5.1 divides the problem of early stopping in two. The first, an autonomy block, tells the model not to ask about work that was already requested and to carry out the next steps it has stated. The second, headed "Delivering work," defines the user's request as the scope of the deliverable. The recommendation is to apply both. Where prompt length has to be limited, the first one used alone keeps most of the effect.